`max_tokens: 0` was the setting for keep-alive requests, which resend an unchanged prefix to hold a 5-minute prompt cache warm, in Anthropic's Claude Fable 5.1 runs of August 26, 2026. Every such request that was answered refreshed the cache, and its response reported no output tokens. Three days earlier, on August 23, the keep-alive requests had used `max_tokens: 1`. Per-session costs on the 20-issue triage schedules agreed within 6% across the two dates.